Week-ahead prep in Claude Cowork asks Claude to read a calendar and find related Slack threads and docs, which live in separate tools. To let Claude work directly in such a tool, the user adds a connector for it, repeating the step for every tool Claude is meant to use. Decisions about what Claude is permitted to reach remain with the user.